Nadia has inherited a half-finished Zoom integration that touches both event ticketing and email, and she needs to know which permissions each API call asks for. The Zoom plugin for Claude, kept at `partner-built/zoom-plugin` in Anthropic's knowledge-work-plugins GitHub repository, has a file for this: `skills/oauth/references/granular-scopes.md`. It maps Zoom API endpoints to their granular OAuth scopes, the permission strings attached to individual endpoints.

One pattern covers every group she uses. Under Zoom Events, that means Tickets, Video On-Demand and Video On-Demand Registrations. Under Zoom Mail, it means Drafts, History, Labels, Mailbox, Messages, Messages.Attachments and Settings. Each endpoint in those groups lists two scopes: a base scope and the same string with an `:admin` suffix. The row for getting a specified email shows the pair:

```
email:read:msg
email:read:msg:admin
```